A release manager's team now ships far more often than it tests its running application, so each test describes a version that is already gone. Anthropic Deputy CISO Jason Clinton's enduring principle for the Deploy (CD) stage speaks to this: "Dynamic testing should match deployment cadence."

His July 21, 2026 article on Anthropic's AI-native software development lifecycle explains the setup. Anthropic maintains a staging environment where it runs external pentesting for major launches and periodic DAST (dynamic application security testing) scans, which catch logic bugs that static scans have missed or can't see. With more code shipping more frequently, Anthropic was at that time implementing continuous AI-powered DAST scans in staging. They look for system-level vulnerabilities, where the assumptions between two or more services are incorrect. Clinton noted that a number of vendors offer these capabilities.